**Two similar errors, two separate checks**

In the logs of a moving company's quoting assistant, two rejections appear that both mention waiting, and the developer assumes they are duplicates. The assistant fetches slow truck availability through async tools on the Claude Messages API.

Whenever `messages` contain a running result (`status: "running"`) or a late result (a further result for a call already answered), the wait tool has to pass two tests:

- It has an entry in `tools`. Failing this gives `a request with a running or late result needs an entry for the wait tool`.
- It is still available after the last message, meaning no mid-conversation tool change has taken it away. Failing this gives `must leave the wait tool available after its last message`.

The second test applies even after every call has ended, for as long as those results remain in `messages`. Both errors are 400 `invalid_request_error` responses.